# Troubleshooting the Slack data analyst bot on Claude Managed Agents

These entries cover the Claude Cookbook's Slack data analyst bot (April 8, 2026), built with Bolt for Python and the beta session methods of the Anthropic Python SDK.

**The thread shows "Analysis failed: ..."** The bot caught an exception. Session start and follow-up turns both run inside `try/except`, and the handler posts `f"Analysis failed: {type(e).__name__}: {e}"` through `app.client.chat_postMessage`. The text after the prefix names the exception class and its message.

**The thread shows "Session terminated unexpectedly" and no report.** The event stream delivered `session.status_terminated`. The bot posts that notice with the link `https://platform.claude.com/sessions/{session_id}` and returns, skipping the summary and file uploads. Open the link to see the trace.

**The session title is shorter than the question.** Claude Managed Agents caps titles at 80 characters and disallows Unicode control and format characters, which Slack occasionally adds to text. Keep this cleanup if you modify session creation:

```python
title="".join(c for c in question if c.isprintable())[:80]
```

**The summary ends with "_(truncated)_".** After `SlackMarkdownConverter().convert()` from `markdown-to-mrkdwn` converted the agent's Markdown, the text exceeded 3,900 characters. The bot cuts it there to stay under Slack's limit of about 4,000.

**A reply gets no response.** Mentioning the bot again is not required. The `@app.event("message")` handler calls `ack()` and then deliberately ignores some messages. Check whether the message was an edit, a delete or another `subtype`; whether it carried a `bot_id`; whether it lacked a `thread_ts` because it was posted outside a thread; or whether its thread is missing from `thread_sessions`, the dictionary that maps threads to session IDs. Only messages that pass all four checks are handed to `continue_session` on a background thread.